Narrowing a problem to exactly one unproved statement is the judge's task in later rounds of `/math-proof:siege` (math-proof plugin), from ESC_ROUND onward and while no complete proof or refutation exists. It writes a stepwise derivation of the goal, or of its negation for a disproof, from that statement and PROVED entries cited by ledger number. Where no such reduction exists yet, the strongest intermediate claim the main line needs next stands in, with a note on what remains. This Chain, together with Missing statement, Why it should hold and Tried so far, appears each round under 'The chain and the missing statement'.